An IT administrator at a Claude Enterprise organization looks after Claude Tag. She wants a Java script that adjusts how replies are configured per Slack channel, pulls metrics and updates instructions, and she needs to know which SDK release is new enough.

The Anthropic Java SDK built up this support over three releases. Version 3.3.0 (2026-10-23) added Claude Tag endpoints for Claude Enterprise organizations. Version 3.8.0 (2026-11-10) added `reply_mode` to Claude Tag Slack channel settings, along with Claude Tag metrics in the analytics summaries and users reports. Version 3.9.0 (2026-11-16) added Update Bundle, which sets a Claude Tag Bundle's instructions, and began returning instructions on Bundle.

Her script touches all three areas, so 3.9.0 is the minimum. A script limited to channel reply settings and metrics could run on 3.8.0.